**The Zoom RTMS flow**

The RTMS flow, as the Zoom plugin in Anthropic's knowledge-work-plugins repository lays it out, has five steps. RTMS stands for Realtime Media Streams, Zoom's access to live meeting media.

1. A meeting starts with RTMS enabled.
2. The app receives the `meeting.rtms_started` webhook.
3. It connects to the Signaling WebSocket.
4. It connects to the Media WebSocket.
5. It receives live audio, video, transcript, chat and share data.